The `user` role in a Claude Console organization grants Playground access and nothing else. Playground is common to every Console organization role, and three roles each add one capability on top of it: `claude_code_user` adds Claude Code, `developer` adds management of API keys, and `billing` adds management of billing. The fifth role, `admin`, combines all of these and can also manage users. Claude Enterprise organizations use a different set of roles.